The lone programmer at a bicycle-parts wholesaler spends Fridays on the same routine: install a missing package, run the test suite, move supplier files into place, and run an analysis script over sales data. She wonders whether one Claude capability can cover such a mixed list.

All four jobs are shell work, which is the territory of the bash tool on the Claude API (`bash_20250124`). It fits development workflows such as build commands, tests and development tools. It fits system automation, including running scripts and managing files. It covers data processing, where files and datasets go through analysis scripts, and environment setup, such as installing packages and configuring an environment.

She adds `{"type": "bash_20250124", "name": "bash"}` to the request's `tools`. Claude requests each command, and her application runs it in a persistent bash session and returns the output as a `tool_result`.